**Worked example: answering a colleague's questions about Claude access**

Priya manages a small group that subscribes to Claude's Team plan. A new colleague, Tomas, sends her three questions, and she works through them in order.

*"I move between my desk and my phone all day. Can I use Claude Cowork in both places?"*

Priya tells him yes. Claude Cowork can be used on desktop and on mobile, and it works on the web as well, which gives him three places to use it.

*"Is it possible to open the Claude apps from a link?"*

She confirms that it is. A link can open Claude Desktop, and a link can also open the Claude mobile app. Tomas has both cases covered, whether he is at his computer or holding his phone.

*"I'd like to try the Claude API too. Does our Team plan include it?"*

Here the answer is no. Priya explains that a Team subscriber pays separately to use the Claude API and Console. She adds that the result would be the same on a Pro, Max or Enterprise subscription, so a different plan would not change it. The Claude Console / API is one way of accessing Claude among five, the others being Chat (claude.ai), Claude for iOS, Claude for Android and Claude Desktop, and Tomas's API experiment would need its own payment on top of the subscription.